A brand that wants to question Claude about what its customers bought at retail, using verified purchases those customers have shared with the brand, can add a plugin built for that job. The same plugin also handles a second task, deciding which retailers show up in Subtotal Link. In the Claude marketplace, its listing carries the name Subtotal: For Brands.